# How to read built-in tool results from a session thread on Amazon Bedrock

These steps apply to the beta session thread endpoints that the Claude API documents for Amazon Bedrock. The goal is to collect the results of built-in tool calls from one thread's events.

**1. Gather two identifiers.** A thread is addressed through its session, so the request path needs a session ID in place of `{session_id}` and a thread ID in place of `{thread_id}`.

**2. Choose how to receive the events.** To have the thread's events streamed, call the endpoint named Stream Session Thread Events:

```
GET /anthropic/v1/sessions/{session_id}/threads/{thread_id}/stream
```

For a listing of the thread's events instead, send the request to List Session Thread Events:

```
GET /anthropic/v1/sessions/{session_id}/threads/{thread_id}/events
```

**3. Match two event types.** When a built-in tool call produces a result, that result can show up under either of these names:

```
user.tool_result
agent.tool_result
```

Write the client so that it handles both. This holds for the streaming endpoint and the listing endpoint alike.

**4. Check the handler for a one-sided filter.** Suppose a developer builds a viewer that displays built-in tool results and has it react to `user.tool_result` events alone. Any result delivered as an `agent.tool_result` event would never appear in that viewer. Adding the second event type to the handler closes the gap. If the same application reads from `/stream` in one place and from `/events` in another, each of those code paths needs to accept `user.tool_result` as well as `agent.tool_result`.